Workflows, meaning predefined series of calls to Claude, are the pattern to use when the developer can picture the flow of steps ahead of time. The other main pattern for Claude applications is the agent, in which Claude plans its own use of tools. A foreseeable sequence of steps is the sign that the application should be built as a workflow.